A regional logistics company has put Dawit, its IT lead, in charge of the organization's Claude account. A colleague who manages a similar account elsewhere mentions a new admin page that lists what to do next, and Dawit wants to know two things: whether his company's plan includes it, and when he should expect to see it.

The page is Home, which shows an organization's next steps to its admins on one page. The claude.com changelog states that Home is generally available on Claude's Team and Enterprise plans and that it is rolling out from December 14. For Dawit, the plan question comes down to whether his company is on Team or Enterprise, since those are the two plans named. On timing, December 14 is the date the rollout starts, and the changelog gives it as a starting point.